Ben Smith, VP of Engineering at Stairwell, described how little setup his cybersecurity company's team needed when giving API data to Claude. In Anthropic's Stairwell case study he said: "We didn't have to tell Claude the schema of our response. We just pasted the API call results into it and said 'Can you summarize this in English?' and it does a really good job." A schema here is the structure of the response data.